"We never got a nudge," says the on-call engineer at a furniture retailer's shopping assistant, after finding that one of Anthropic's cases closed with no answer from the team. Their alerts fire only on incoming messages from Anthropic.

Those messages are Safety Notices, and they aren't a dependable reminder of an open Safety Case. A Safety Case with no file in your Case bucket, the bucket in your own cloud account where Anthropic can write Safety Case files, gets no automatic reminder. The alerts should be driven by the cases themselves. With the Safety Cases API (in beta, part of the Compliance API), a job polls regularly with `updated_at[gte]` and tracks each Safety Case whose `status.type` is `open`. A case that gets no valid response within 7 calendar days of `created_at` closes with the reason `window_ended`.